**Should I write my Linear MCP token to a file the agent can load?**

*I assumed a Claude Managed Agents agent needs the token in its container before it can call MCP tools on `mcp.linear.app`.*

That assumption is wrong, and no file is needed. Store the token as a credential in a vault, the credential store that Anthropic manages for you. When the agent makes an MCP tool call, the call goes through an Anthropic-side proxy, which fetches the credential from the vault and adds it to the outbound request. The token is never placed in the sandbox.

One caution applies to vaulted credentials generally: responses reach the sandbox unredacted, so a service that echoes the credential back would expose it. Allow only hosts you trust.